**Q: Our app marked a text as delivered as soon as Telnyx accepted it. Does the Telnyx AI plugin have anything for that?**

Yes, that is the scenario behind the `telnyx-messaging` skill. The Telnyx AI plugin, listed in the Claude marketplace, describes the skill as an offline Telnyx diagnostic about delivery evidence for both SMS and MMS. The case it names reads: "The application counted an accepted message as delivered." The skill belongs to a plugin that offers ten offline guides for troubleshooting Telnyx messaging, numbers, voice events and AI Assistants, and that interprets delivery results among others.